# Raw responses in the `anthropic` Python SDK 1.x

The `.with_raw_response` accessor lets a call such as `client.messages.with_raw_response.create(...)` hand back a response object carrying headers and status along with the body. In the 0.x releases of the `anthropic` Python SDK, that object was a `LegacyAPIResponse`, whichever client produced it. Version 1.x returns an `APIResponse` from the sync client and an `AsyncAPIResponse` from an async client. These two classes were already what `.with_streaming_response` returned, so both accessors now share them.

Two breaking changes follow. The first affects every client, sync included: `.text` and `.content` are no longer attributes. Code that read `r.text` now calls `r.text()`, and code that read `r.content` now calls `r.read()`. The second affects async clients only. On `AsyncAPIResponse`, the methods `parse()`, `json()`, `text()` and `read()` are coroutines, so each call needs `await`. A sync `r.parse()` is written exactly as before.

| 0.x | 1.x sync | 1.x async |
|---|---|---|
| `r.parse()` | `r.parse()` | `await r.parse()` |
| `r.text` | `r.text()` | `await r.text()` |
| `r.content` | `r.read()` | `await r.read()` |

Metadata did not move. The attributes `.headers`, `.status_code`, `.url`, `.request_id`, `.retries_taken`, `.http_response` and `.elapsed` read the same in 1.x as in 0.x. They are plain attributes on both new classes, which means an `await` never belongs in front of them, even when the object is an `AsyncAPIResponse`. A useful way to remember the split: on an async client, reading the body is awaited and reading the metadata is not.